Jonas leads operations at a ticketing company and is reviewing a plugin for his team. He has seen that it can read, create and delete things in a cluster, and he wants to know whether its command-line coverage stops there.

The coverage goes further. The Kubernetes MCP Server, listed in the Claude plugin marketplace, manages a Kubernetes cluster via kubectl. Besides `kubectl_get`, `kubectl_describe`, `kubectl_create`, `kubectl_apply`, `kubectl_delete` and `kubectl_logs`, its tool list includes five more kubectl tools:

```
kubectl_patch
kubectl_rollout
kubectl_scale
kubectl_context
kubectl_generic
```

The listing's feature summary explains only the first six and ends with "and more", so these five appear by name in the full tool list. For his review, Jonas can record eleven tools with the `kubectl_` prefix in the Kubernetes MCP Server: the six described ones plus patch, rollout, scale, context and generic.